**Q: I'm maintaining an MCP client. When the LLM asks for a tool during sampling, my client runs that tool, right?**

No, the server runs it. In Model Context Protocol sampling with tools, the server supplies tool definitions in its `sampling/createMessage` request, the client forwards them to the LLM, and the LLM replies with `tool_use` blocks and `stopReason: "toolUse"`. Your client returns that response to the server, after presenting the calls to the user for review in the illustrated flow. The server then executes them, for example `get_weather("Paris")` and `get_weather("London")`, and sends a new sampling request with the results. Neither the client nor the LLM executes the tools. Your client must declare `sampling.tools` to receive these requests. Sampling is deprecated as of protocol version `2026-07-28`.